**Deciding between hand-built requests and the SDK helper for Claude message threads. What do I actually gain?**

The thread helper applies several rules of this beta for you. It drops `system` and `tools` from continue requests, where they would cause a 400 error, and it resends fixed fields like `model` on each turn. It also handles a `pause_turn` stop: call `send()` with no messages, and it issues the empty continue request and replays the conversation on a 404 error. The method is `Send()` in Go and C#, and `send_message()` in Ruby. In Python:

```python
thread = client.beta.messages.thread(
    model="claude-opus-5-6",
    max_tokens=1024,
    system="You are a support agent for Acme.",
)
reply = thread.send({"role": "user", "content": "Check my order."})
if reply.stop_reason == "pause_turn":
    reply = thread.send()
```